`web_fetch`, the built-in tool of Claude Managed Agents (beta) that returns web pages, should have its permission policy set to `auto`. The reason is that any URL the agent fetches can carry data to the site it points to. Under `auto`, the server evaluates each fetch and allows it, denies it or pauses it for approval. This Python entry goes in the agent toolset's `configs`:

```python
{
    "name": "web_fetch",
    "enabled": True,
    "permission_policy": {"type": "auto"},
}
```